Because an AI's reply is written word by word, it is easy to assume that the thinking behind it also moves a single word at a time. That assumption is wrong: the writing proceeds one word at a time, while the thinking does not. This distinction holds for AI models like Claude in general, which work by prediction through a mechanism much more complex than most people would expect.